A chat backend passes each new user turn to a Managed Agents session as an event. Does that hand-off appear in the backend's OpenTelemetry traces? It does, once a tracer provider is registered, because an event sent to a session is one of the requests the Anthropic SDK traces. The feature responsible is SDK tracing. It is offered for Managed Agents on three platforms: Claude Platform on AWS, the Claude API, and Claude Models on Google Cloud (Anthropic managed). What the agent then does with the event belongs to API tracing instead.